**A dedicated apt repository for the Claude Desktop offline package**

The offline Linux package of Claude Desktop on third-party (3P) belongs in an apt repository of its own when you serve it yourself. The reason is how `apt` treats devices that run the standard package. If such a device can reach the repository that holds the offline package, `apt` swaps the standard package for an offline version that is the same or newer.